**I assume the Paperform plugin for Claude only converts PDFs into forms, so I'd need to export my questionnaire to PDF first. Is that right?**

That step isn't needed. The plugin's `document-to-form` skill accepts three kinds of input, according to its listing in the Claude marketplace: an uploaded PDF, an uploaded document or pasted text. From any of these it produces an online Paperform form. You could upload the questionnaire as a document or paste its text directly. PDFs are supported too, and "turn this PDF into a form" is one of the requests the skill is meant for, along with "make this paper form online".